Two sister apps, a pet-sitting marketplace and a house-cleaning marketplace, each removed the AWS roles from an Amazon S3 bucket and now want the bucket back in service. One team built with Terraform, the other with CloudFormation.

Both buckets are customer-owned storage for Enterprise Frontier Safeguards (EFS), a beta feature of Claude Platform, and the way back depends on the tool.

The Terraform team runs an apply, which creates the IAM roles again. The CloudFormation team can't do the equivalent: deploying the template again doesn't restore Anthropic's access. That team contacts its Anthropic account team before selecting the bucket for any workspace.

Neither team selects its bucket until the roles are back. On Claude Platform on AWS, or with fixed role names, the save can succeed even though Anthropic can't write to the bucket.